Verified and Community are the two labels that public plugins carry on Claude's Plugins page. Anthropic's Claude changelog states that "public plugins are labeled Verified or Community." The Plugins page, where these labels appear, is the single page that replaced the separate Skills, Connectors, and Plugins tabs on Free, Pro, Max, and Ultra plans.